**Steering Research toward internal documentation**

Research in the Claude apps can draw on internal context such as Gmail, Google Calendar, and Google Docs when these are connected. If Research is on and the Google integrations are turned on, but Claude isn't pulling from internal documentation, the user should steer it with the prompt "Pull relevant context from [relevant internal knowledge source]." The bracketed part is replaced with the actual source, as in "Pull relevant context from Google Docs." Research requires a Pro, Max, Team, or Enterprise plan and web search.